**What the Admin API covers in the ant CLI and SDKs**

The Admin API, as released in beta in the ant CLI and Anthropic's SDKs on Aug 26, 2026, covers nine areas of organization management. They are organization info, members, invites, workspaces, API keys, rate limits, service accounts, workload identity federation, and customer-managed encryption keys. The SDKs that carry this coverage are those for Python, TypeScript, C#, Go, Java, PHP, and Ruby.